**What type does a file upload take in Go, and what content type is sent?**

*Do I hand the Anthropic Go SDK a path? I was also expecting my JSON upload to be labeled as JSON.*

You pass a reader. Parameters that represent file uploads in multipart requests, such as the `File` field of `anthropic.FileUploadParams`, have the type `io.Reader`. The SDK sends whatever the reader contains as one part of a multipart form.

That part's content type is `application/octet-stream` unless your reader has a `ContentType()` method. To label JSON yourself, wrap the reader with the `anthropic.File()` helper, which takes a reader, a file name and a content type:

```go
anthropic.File(file, "custom-name.json", "application/json")
```

Here `file` is the reader, for example a file returned by `os.Open()`.